Kuliko AI is a partner plugin listed in the Claude marketplace, where it carries the tagline "Your Learning Companion." The plugin connects a user's Kuliko study library to Claude. According to the listing, once the library is connected, the user's notes, PDFs, slides and documents can be turned into four kinds of study material: flashcards, quizzes, summaries and mind maps.